Fatima maintains an admin service for a manufacturing company on Claude Enterprise. Its logs record only status numbers, so when a call to reopen connector requests failed with 403, the on-call engineer had little to go on. She wants the failure handler to capture something more specific.

The call goes to the Delete Connector Request Block endpoint, `DELETE /v1/organizations/connector_request_blocks/{directory_connector_id}`, which lifts the block on member requests for one directory connector. It belongs to the beta Connectors API for Claude Enterprise organizations. The endpoint can return the error `sandbox_egress_restricted` with HTTP status 403. That code is the value of `error.details.error_code` in the response body, so Fatima's handler should parse the body and log that field next to the status.

Her handler also needs a fallback branch, because this endpoint, like any Claude API method, can return the general HTTP errors as well.